When all Claude API calls that name `claude-opus-4-20250514` or `claude-sonnet-4-20250514` fail, the reason is model retirement. Those IDs belong to Claude Opus 4 and Claude Sonnet 4, which Anthropic retired on June 15, 2026. The suggested replacement for the Opus model is Claude Opus 4.8, and for the Sonnet model it is Claude Sonnet 4.6. A researcher who still needs the retired models can ask for continued access via the External Researcher Access Program.